**I ran `helm upgrade` on the Managed Agents sandbox chart and got `no matches for kind "SandboxTemplate"`. I'm new to Helm. What happened?**

GKE removed the `v1alpha1` version of the Agent Sandbox API before this self-hosted Claude Managed Agents environment was switched to `v1beta1`. In that state `helm upgrade` of the sandbox chart fails with the error you saw, and the remedy is to reinstall the chart.

Timing matters: reinstall only once the cluster has stopped listing `v1alpha1`. Check with this command:

```bash
kubectl api-versions | grep agents.x-k8s.io
```

If only `v1beta1` appears, you can reinstall. Meet the move's requirements first, which include cluster administrator rights and Helm 3 or Helm 4.1.1 or later. Rehearse on a staging cluster if you can.